The web-artifacts-builder skill, found in Anthropic's anthropics/skills repository, gives Claude five steps for building frontend claude.ai artifacts:

1. Initialize the frontend repo with `scripts/init-artifact.sh`.
2. Develop the artifact by editing the generated code.
3. Bundle all code into a single HTML file with `scripts/bundle-artifact.sh`.
4. Display the artifact to the user.
5. Test the artifact, which is optional.

The two scripts are run like this:

```bash
bash scripts/init-artifact.sh <project-name>
bash scripts/bundle-artifact.sh
```